Amazon Bedrock is a partner-operated way to use Claude: AWS runs the service. Three traits come with it. Its release schedules vary, it offers a subset of features, and its model IDs begin with `anthropic.`. None of this describes Claude Platform on AWS, a separate offering that Anthropic operates through AWS infrastructure and that uses bare model IDs such as `claude-opus-5-6`. The two should not be treated as one product.